**Q: New to Claude Code here. If I run `claude mcp add` and leave off `--scope`, where does the server go? And what values can I pick?**

With no `--scope` flag, the MCP server goes into the `local` scope. That default applies to both `claude mcp add` and `claude mcp add-json`.

These commands can write to three scopes: `local`, `user`, and `project`. A fourth scope, `managed`, exists but isn't writable this way. It contains servers your organization provides through the `managedMcpServers` managed setting, which Claude Code reads only from managed settings. Passing `--scope managed` therefore fails with `Cannot add MCP server to scope: managed`, and you need to choose one of the three writable scopes.